**How a mod reacts to presses and typing**

Whenever someone presses a button, types in a field, or chooses from a list that a Claude Code mod has drawn, Claude Code invokes the function attached to that control, and the code executes inside the mod's module. For text fields, that means giving `Input` an `onSubmit(value)` or `onInput(value)` function. A mod that needs to know which app a button press came from reads `e.surface` in the `onPress(e)` callback of `Button`.

```javascript
Input({
  key: 'new-note',
  value: '',
  onInput: (value) => { /* ... */ },
  onSubmit: (value) => { /* ... */ },
})
```